# How to Log a Device Out of Your Claude Account

Claude lets you end a login on another device remotely, or end the one you are using, from the same list of active sessions. A session is a device or browser currently logged in to your account.

**Open the list**

1. Click your profile icon in the bottom-left corner.
2. Go to **Settings > Account**.
3. Scroll down to **Active sessions**. If you have the updated Settings layout, look for the heading **Where you're logged in** instead.

**End a session on another device**

1. Locate the session you want to terminate.
2. Click the three-dot menu (⋮) beside it.
3. Choose **Log out**.
4. Confirm in the modal that appears.

The device is now logged out of your Claude account and has to log in again before it can reach the account. Two exceptions apply. Claude Code is not logged out by this action. An Apple Watch signs back in by itself when it is near your iPhone.

**End the session you are using now**

1. Locate the entry marked **Current**.
2. Click its three-dot menu (⋮).
3. Choose **Log out**.
4. Confirm your choice.

Logging out of the current session this way has the same effect as logging out from Claude's main menu, so you can use whichever is closer at hand.